**Can the Claude desktop app talk to a little hardware gadget I build myself?**

Yes. Claude for macOS and Windows can connect Claude Cowork and Claude Code to maker devices over BLE (Bluetooth Low Energy). With that link, developers and makers can build hardware that displays permission prompts, recent messages and other interactions.

Two conditions apply. The BLE API is only available when the desktop apps are in developer mode, which you turn on through Help → Troubleshooting → Enable Developer Mode. It is also intended for makers and developers and "isn't an officially supported product feature," in the words of the README for the GitHub repository anthropics/claude-desktop-buddy.